Summarized thinking, requested in the Claude API with `"display": "summarized"` in the `thinking` parameter, has specific timing when streamed from Claude Opus 5.6 or Claude Sonnet 5.6. A thinking block is the part of the response that holds the model's thinking, and on these two models its summary arrives only when that block finishes. The Python SDK argument that requests the summaries is:

```python
thinking={"type": "adaptive", "display": "summarized"}
```